**Q: Background subagents in Claude Code just get auto-denied whenever they need a permission, don't they? I've been avoiding them for that reason.**

That was the earlier behavior, and Claude Code 2.1.186 changed it. Background subagents, the agents Claude launches to work on delegated tasks in the background, now surface their permission prompts in the main session instead of being auto-denied. The dialog shows which agent is asking, so you can tell requests apart when several agents are running. Pressing Esc denies just that tool. On 2.1.186 or later, the decision comes to you in the main session.